**Making a self-hosted runner register directly with Anthropic**

To have a Claude Code self-hosted runner skip the self-hosted Agent Proxy when it registers, work in two steps. First, reopen the runner's direct access to the Anthropic API, keeping in mind that this also gives sessions a route to the API around the proxy. Second, start the runner with direct registration turned on, either by setting the environment variable `SELF_HOSTED_RUNNER_NO_AGENT_PROXY_SESSION_TOKENS` to `1` or by passing this flag:

```
--no-agent-proxy-session-tokens
```